# Code review: a launch script for Claude Code Remote Control

A teammate submitted this line to start Claude Code's Remote Control server, the `claude remote-control` process that starts sessions. The machine runs a release later than v2.1.300.

```bash
claude --settings ./rc-settings.json remote-control --sandbox
```

**Comment 1: `--settings` is in the wrong position.** Here it is a global `claude` flag, because it comes before the `remote-control` verb. A flag in that spot never reaches the sessions the server starts. Since `--settings` configures those sessions, Claude Code refuses to start instead of dropping it, with an error that names the flag and says it "is not carried over to the sessions Remote Control starts". The refusal also covers `--setting-sources`, `--permission-mode`, `--disallowed-tools`, and `--mcp-config`. Please take the flag out of that position and give Remote Control's own options after the verb. Run `claude remote-control --help` for the list.

**Comment 2: delete `--sandbox`.** This flag and `--no-sandbox` had no effect on `claude remote-control` and were removed from it in v2.1.300. With either one after the verb, the server exits with code 1, in this case printing `--sandbox is not supported by claude remote-control`. To get the sandboxing you intended, set `sandbox.enabled` to `true` in a settings file.

**Comment 3: pick a spawn mode.** If the question `Choose [1/2] (default: 1):` gets no answer, Remote Control does not start. Someone could rerun the command and choose, but for a script it is simpler to pass `--spawn=same-dir` or `--spawn=worktree`, which skips the question.

Suggested replacement:

```bash
claude remote-control --settings ./rc-settings.json --spawn=same-dir
```